**`target_organization_uuid` and `target_organization_id`**

Both fields belong to the `parent_organization_centralized_management_organization_updated` activity in the Claude Compliance API feed (`GET /v1/compliance/activities`), and both point to the organization whose approval of its parent's Centralized Management setup changed. `target_organization_uuid` holds that organization's UUID and is the field to use. `target_organization_id`, with values such as "org_01HX...", is deprecated. One limit applies to the UUID field: events recorded before it existed do not have it set.